**Diagnostic information in the "Diagnostic command" example**

The "Diagnostic command" in the command-development skill's marketplace-considerations reference (plugin-dev plugin) shows what a Claude Code slash command can print when an operation fails. The reference recommends diagnostic information that helps with debugging, plus a request that the user include it when asking for support. The environment part reads:

```markdown
Environment:
- Platform: $(uname)
- Shell: $SHELL
- Working directory: $(pwd)
- Command: /command $@
```

These four lines report the platform, the shell, the working directory and the command with its arguments, where `/command` is a placeholder name.